**FAQ: why a settings response contains a list of API keys**

The Claude Compliance API's effective organization settings endpoint returns an `api_keys` array alongside the organization's enforced settings. These answers cover that array.

**Whose keys are they?**
They are all the Compliance Access Keys configured for your parent organization. The array does not depend on which linked organization you put in the path, so two different organizations return matching lists.

**Is that always the case?**
There is one exception: a key for one organization lists only that organization's keys.

**What does an entry look like?**

```json
{
  "type": "compliance_api_key",
  "id": "apikey_01Hx7k2mP9nQ4rS6tU8vW0xY",
  "name": "Compliance Export Key",
  "scopes": ["read:compliance_activities", "read:compliance_org_data"],
  "is_active": true,
  "created_at": "2026-03-14T09:30:00Z",
  "created_by_id": "user_01Jz3a4bC5dE6fG7hI8jK9lM",
  "expires_at": null
}
```

**Can I recover a lost key from this list?**
No. The secret value is never returned.

**Will I always see who created a key?**
Not always. `created_by_id` holds the ID of the user who created the key, but it can be `null`.

**Why is a key that we deactivated still here?**
Deactivated keys are kept in the list, marked `is_active: false`, so that you can review which keys previously had access.

**One key lists only `read:compliance_org_settings`. Does it still work?**
That scope no longer grants access. Before June 30, 2026, the effective settings endpoint required it as a separate scope. It has since been retired and cannot be selected or granted when a key is created. Keys that carry nothing else stay visible in `api_keys` so that you can audit them and clean them up. The endpoint now requires `read:compliance_org_data`.